# Troubleshooting: Claude Tag cost is missing from the per-user cost report

Claude Tag is Claude in Slack. This entry covers missing Claude Tag cost in `GET /v1/organizations/analytics/user_cost_report`, the legacy per-user cost endpoint that Claude Enterprise organizations call with a `read:analytics` API key.

**Symptom: a busy Slack channel contributes nothing.**
The report holds only cost attributed to a user account. Claude Tag usage in Slack channels has no user account, so it is excluded, as is Code Review usage. To see all cost by product, request `GET /v1/organizations/analytics/cost_report` with `group_by[]=product`.

**Symptom: one member's direct messages with Claude Tag do not appear.**
One-to-one direct messages are reported with product `claude-tag`, but only for members who have connected a Claude account. Check whether this member has connected one.

**Symptom: filtering by `claude_tag_user_ids[]` finds nothing for a known user.**
This filter expects Slack user IDs, which look like `U0123ABCDEF`. It does not take claude.ai user IDs. Even with the right ID type, it never matches usage that is not Claude Tag, and it never matches Claude Tag usage that is not attributed to a single user.

**Symptom: listing every category still leaves some usage out.**
`claude_tag_categories[]` accepts five spend categories: `dm`, `engaged`, `monitoring`, `proactive` and `scheduled`. Usage that has no category never matches the filter, whichever values are listed. To get per-category values, add `group_by[]=claude_tag_category`.

This request narrows the report to one Slack user's usage in the `dm` category:

```
GET /v1/organizations/analytics/user_cost_report?starting_at=2026-06-01T00:00:00Z&claude_tag_categories[]=dm&claude_tag_user_ids[]=U0123ABCDEF
```